Events can keep arriving after a client tells a running Claude Managed Agents session to stop. The session works on to a safe boundary before going idle, so the client should not abandon the stream as soon as the request is sent. It reads on until the session terminates or idles for a reason other than `requires_action`. The stop request is an ordinary event, `user.interrupt`, sent here with the TypeScript SDK:

```ts
await client.beta.sessions.events.send(session.id, {
  events: [{ type: 'user.interrupt' }],
})
for await (const event of stream) {
  if (event.type === 'session.status_terminated') break
  if (event.type === 'session.status_idle' && event.stop_reason.type !== 'requires_action') break
}
```